A backend engineer is about to let Claude Code run scripts from an unfamiliar open-source project inside the sandbox. His machine holds credential files and his shell has secret environment variables, and he asks whether those scripts can be kept from reading either.

Claude Code 2.1.187 added a setting for this, `sandbox.credentials`. It blocks sandboxed commands from reading two kinds of thing: credential files and secret environment variables.

The setting concerns sandboxed commands, so it fits his case, where the project's scripts run in the sandbox. He needs Claude Code 2.1.187 or later, since that is the release that introduced it, and he configures `sandbox.credentials` before letting the scripts run.